A recruiting tool keeps a session open for each hiring campaign. The developer edits the agent so that it can screen hundreds of résumés with parallel background workers, but a campaign opened last week doesn't gain the ability.

Claude Managed Agents (beta) copies the agent's dynamic workflows setting into a session when that session is created. Dynamic workflows, controlled by `workflows` in a `multiagent` block of type `multiagent_20261001`, let the agent write a program that runs many agents. Changing the agent later, whether to enable or disable them, leaves existing sessions as they were. To get the new setting, create a session after the update. With the Python SDK:

```python
session = client.beta.sessions.create(
    agent=agent.id,
    environment_id=environment.id,
)
```

Here `agent` is the updated agent and `environment` is the environment to run in. Amazon Bedrock doesn't offer the `multiagent_20261001` type.